**Q: I have a grad project on type 2 diabetes genetics, and I keep bouncing between websites to get from association hits to some kind of mechanism. Could Claude chain those lookups?**

It can with ToolUniverse, the scientific tools extension for the Claude Desktop App. The pattern is a variant-to-gene-to-pathway workflow. Claude searches the GWAS Catalog (genome-wide association studies) for disease-associated variants and maps the SNPs to genes with Ensembl and NCBI databases. Functional annotations come from Gene Ontology, tissue-specific expression from GTEx, and pathways from KEGG and Reactome. Try this prompt:

```
From GWAS hits for type 2 diabetes, map variants to candidate genes, summarize functional annotations and tissue expression, and return enriched pathways with supporting references and links to primary sources.
```